Working from old meeting notes, Lena addressed a proposal about the public MCP (Model Context Protocol) server catalog to Tadas Antanavicius, believing he led the group in charge. A colleague told her the leadership had changed.

The group is the MCP Registry Working Group, which maintains the official MCP Registry. On 2026-07-30, Tadas Antanavicius (@tadasant, PulseMCP) stepped down as Lead, and Radoslav Dimitrov (@rdimitrov, Stacklok) became the sole Lead. Tadas did not leave: he remained a WG Member. The change matters for Lena because, under the group's charter, the WG Lead decides proposal prioritization and meeting scheduling autonomously, while technical design within scope is settled by WG consensus. She should direct the prioritization question to Radoslav Dimitrov, and she can raise the technical discussion at the weekly 30-minute working session or in the `#registry-dev` Discord channel.